**Troubleshooting: Anthropic OpenTelemetry spans show no status**

*Symptom.* Some OpenTelemetry spans from the Claude API or the Anthropic SDK have neither `OK` nor `ERROR` as their status, often spans for streams.

*Explanation.* These spans have three possible statuses. `OK` marks a completed step and `ERROR` marks a failed one. An unset status marks a step that stopped without doing either, as happens when the application sends a `user.interrupt` event.

For streams, the span ends at the moment the stream ends, and the status depends on how it ended:

- The application closed the stream before the API did: the status is unset.
- The API closed the stream without a failure: the API span is `OK`.
- The stream is one that never completes, such as `anthropic.sessions.events.stream`: the SDK span is unset, or `ERROR` if the stream fails.

*What to check next.*

1. Read `error.type`. On a failed request it holds the error type, for example `rate_limit_error`. An API span shows `api_error` when a failure in the API ended the request or its stream and no error response was sent.
2. Read `http.response.status_code` with care. This integer is the HTTP status of the final response, but for a stream it is the code sent with the headers. It is missing when no response arrived.
3. Identify the request. `anthropic.request.id` matches the `request-id` response header, `http.request.method` gives the method (for example `POST`), and `http.route` gives the endpoint path with placeholders, such as `/v1/sessions/{session_id}`.